**Q: What should I log to tell whether co-browsing help is working on my forms?**

The Form Completion Assistant use case in the partner-built Zoom plugin (Anthropic's knowledge-work-plugins repository) sends a `"form_completion"` event through `analytics.track` with eight fields. The values below are its sample values:

```javascript
const metrics = {
  formType: "loan_application",
  assistanceRequested: true,
  assistanceDuration: 420, // seconds
  stepWhereHelpRequested: 2,
  completionRate: 1,       // 1 = completed, 0 = abandoned
  timeToComplete: 1200,    // seconds
  fieldsModified: 18,
  validationErrors: 2
};

analytics.track("form_completion", metrics);
```

Both `assistanceDuration` and `timeToComplete` are measured in seconds. Despite its name, `completionRate` is a flag for one form, with 1 for completed and 0 for abandoned. The event is meant for tracking form completion with and without assistance.